**Does blocking image links also shut off web fetch?**

*I assumed **Allow images and PDFs by URL** was a master switch for everything in Claude that touches the internet.*

It's narrower than that. The setting, found on the **Capabilities** page of the Claude Console, governs images and PDFs supplied with a `url` source. Web search, web fetch, and the MCP connector each have a setting of their own on that same page. An organization admin who wants to change any of those three needs to use its separate control, because the image and PDF URL setting is distinct from them.